`"type": "plugin"` labels each entry of the `data` array in a list response from the Claude Enterprise Plugins API, and a `next_page` token sits beside that array. The identifying fields of an entry look like this excerpt:

```json
{
  "type": "plugin",
  "id": "plugin_01Hq3vX8kZcN2mB7pR4tY9wL",
  "name": "sales-toolkit",
  "display_name": "Sales Toolkit",
  "description": "Account research and call prep for the sales team.",
  "manifest_version": "1.4.0",
  "created_at": "2026-09-01T17:04:11Z",
  "updated_at": "2026-09-15T14:12:30Z"
}
```

The `id` begins with `plugin_`, `name` and `display_name` are separate values, and `manifest_version` is a string here.